**Q: Any harm in creating a user profile and using its ID in the very next line of code? Target is Claude Models on Google Cloud (Google managed).**

The profile may not have arrived yet. For this platform you create user profiles in an organization on the Claude API (or on Claude Platform on AWS), and a new one can take a minute or more to reach Claude Models on Google Cloud (Google managed).

Create the profile when the end customer signs up, rather than right before their first request. Keep the ID with the customer's account and send it later in the `anthropic-user-profile-id` header to attribute their requests. A short fixed pause in code isn't a dependable substitute, because "a minute or more" gives no upper limit. On this platform, a successful response also doesn't confirm that the ID matches one of your profiles.